An activity log in a ski resort's staff-scheduling tool reads "Cancelled by the assistant" every time a rota-building job halts early. A manager points out that she had simply archived the session herself.

The job is a workflow run from dynamic workflows in Claude Managed Agents (beta). When `workflow_run.status_ended` carries `result.type` `stopped`, either the agent stopped the run or the session was archived, and the event doesn't say which. A plain "Stopped" is accurate for both. After archiving, this event doesn't arrive on the stream, so the tool reads it by listing the session's events.

A run that couldn't finish is a different case, with this shape in `result`:

```json
{"type": "error", "error": {"type": ..., "message": ...}}
```

Only an `error` result has `result.error`. The event has no top-level `error` field, so the log reads failure details from inside `result`.